Next Monday, a sales team gets to have Claude work in their browsers for the first time, and their training lead, Sam, has started writing an onboarding guide from scratch. He isn't sure what it should cover.

Anthropic recommends sharing three Help Center articles with users before they start using Claude in Chrome, the extension that lets Claude read, click, and navigate websites:

- "Get started with Claude in Chrome" covers installation and core capabilities.
- "Use Claude in Chrome safely" covers risks and best practices.
- "Claude in Chrome permissions guide" explains how users control what Claude can access.

Sam can send these three links ahead of the launch. If his organization is on an Enterprise plan, the message can double as the announcement, because users aren't automatically notified when the extension is enabled for an Enterprise organization.